Terminal growth of 3.5-5.0% goes with the optimistic scenario in one Anthropic valuation template. That scenario pairs the higher terminal rate with revenue growth from the top end of projections, significant expansion in margins, less capital expenditure (CapEx) intensity and a lower weighted average cost of capital (WACC) that results from a smaller risk premium. The `dcf-model` skill in the model-builder plugin of the anthropics/financial-services GitHub repository names it the Bull case, one part of a three-case framework for discounted cash flow (DCF) models.